# Troubleshooting: one library submission shows two accepted records

**Symptom.** A report built on the Compliance API feed (`GET /v1/compliance/activities`) counts more accepted organization library submissions than expected. Two `org_library_submission_resolved` activities share a `library_submission_id`, and both have `decision` set to "accepted".

**Cause.** This activity type is written when a member's skill or plugin submission is accepted or denied, and also when an accepted one finishes publishing. The boolean `publish_completed` says whether publication was done at the moment the record was written. When publication completes together with the acceptance, a single accepted record exists and the flag is `true`. In the other case the first record has `false` and an empty `published_plugin_version_id`; if publication completes later, a second accepted record follows with `true`.

**Fix.** Count acceptances by distinct `library_submission_id`, and take `published_plugin_version_id` from the record where `publish_completed` is `true`.

**Related surprises**

- *`content_hash` is empty.* The field holds the hex SHA-256 digest of the submitted version's archive, as submitted, and never the content. It is set only when `publish_completed` is true, and even such a record may leave it empty.
- *`attestations` vanished.* Legal attestations given with the decision, such as "safe_for_phi", are not repeated: the optional array is empty on a second accepted record. Read it from the first one. It is also empty when none were given.
- *`destination_marketplace_id` is empty.* Check `decision`, which can be "accepted", "denied" or "unspecified". A denial has no destination marketplace, while `source_plugin_version_id` is the exact version decided on.